`timeZone` is a Claude Code setting (v2.1.257 or later) that displays interface times in a zone other than your system's. It applies to the times that `timeFormat` controls, meaning the turn duration message and the transcript viewer timestamps. The value is an IANA time zone name such as `"UTC"` or `"Europe/Dublin"`. When `timeFormat` is `"24-hour-utc"`, times stay in UTC and the key is ignored. It is unset by default, and both an unset key and an unrecognized name leave times in the system time zone.

```json
{
  "timeZone": "Europe/Dublin"
}
```